A second-year student meets her first clinic client, who came in about one problem but mentions two others. Afterward she has to record a follow-up phone call and send an ordinary letter.

Claude for Legal's legal-clinic plugin, published by Anthropic, has a command for each task:

```
/legal-clinic:client-intake
/legal-clinic:client-comms-log
/legal-clinic:client-letter
```

`client-intake` runs a structured intake with cross-area issue spotting, which suits a client whose troubles span several practice areas. `client-comms-log` logs a client communication in a per-case record that is append-only, so the phone call is added to what is already there. `client-letter` produces routine client correspondence from templates, and two skills stand behind it: client-letter and plain-language-letters. The letter, like every output of these plugins, is a draft for attorney review and is not legal advice.